**Runbook: first boot of the Claude apps gateway**

*Before starting.* The Claude apps gateway, the self-hosted service that Claude Code clients sign in to, depends on PostgreSQL 11 or later for its device sign-in flow and rate-limit counters. On PostgreSQL 11, 12 or 13, the gateway server must run Claude Code v2.1.290 or later. Even the smallest tier of a managed service works, and `?sslmode=verify-full` is the recommended TLS setting. Grant the database role permission to create and alter tables, since the gateway applies its own schema migrations at boot.

*Starting.* Under Docker Compose, use a container image you built around the `claude` binary. Publish port 8080, mount `gateway.yaml` read-only at `/etc/claude/gateway.yaml`, and set `OIDC_CLIENT_SECRET`, `GATEWAY_JWT_SECRET` and `GATEWAY_POSTGRES_URL`. Have the service wait for a healthy Postgres. Pass `AWS_ACCESS_KEY_ID`, `AWS_SECRET_ACCESS_KEY` and `AWS_SESSION_TOKEN` only when testing locally, and rely on an instance role in production.

*Expected stderr on a fresh database,* in order:

```text
{"ts":"2026-06-10T17:03:21.114Z","evt":"config.load","path":"/etc/claude/gateway.yaml","sha256":"…"}
[gateway] 2026-06-10T17:03:21.395Z info waiting for migration lock (another replica may be migrating; check pg_locks for key 6775156 if this persists)
[gateway] 2026-06-10T17:03:21.408Z info migration 1 applied
…
[gateway] 2026-06-10T17:03:21.431Z info migration 8 applied
[gateway] 2026-06-10T17:03:21.512Z info claude gateway listening on http://0.0.0.0:8080
```

A startup banner appears between the migration lines and the listening line. If the lock message persists, another replica may be migrating, so inspect `pg_locks` for key 6775156.

*After the listening line.* A gateway on the minimal quickstart configuration answers any client address. Add `access_control` to `gateway.yaml` if only some addresses should be served.